# How to Collect the Marketplace Values for a Zoom App's `.env` File

The Zoom plugin, a partner-built Claude plugin for planning, building and debugging Zoom integrations, lives in Anthropic's knowledge-work-plugins repository on GitHub. Its Zoom Apps SDK environment variables reference names the standard `.env` keys for a Zoom App and says where each value comes from. Four of those values are found in Zoom Marketplace, and these steps gather them.

**Step 1. Open App Credentials.** In Zoom Marketplace, go to your Zoom App and then to App Credentials. The values for two required keys are there: `ZOOM_APP_CLIENT_ID`, which serves OAuth and app identity, and `ZOOM_APP_CLIENT_SECRET`, which is used for the OAuth token exchange. The client secret must be kept server-side only.

**Step 2. Open the redirect settings.** The third required key is `ZOOM_APP_REDIRECT_URI`, the OAuth callback URL. Its value is under your Zoom App in the OAuth allow list / redirect settings.

**Step 3. Open Basic Information.** `ZOOM_APP_URL` holds the URL that the Zoom client loads. The reference marks it as "Usually" required, unlike the first three keys, which are marked "Yes". Look under your Zoom App, in Basic Information, at the Development URL / Home URL.

**Step 4. Fill in the file.** The keys gathered so far, with their values left blank, look like this:

```bash
ZOOM_APP_CLIENT_ID=
ZOOM_APP_CLIENT_SECRET=
ZOOM_APP_REDIRECT_URI=
ZOOM_APP_URL=
```

The first two lines come from App Credentials, the third from the OAuth allow list / redirect settings and the fourth from Basic Information.